A team testing a sports-scores agent filters browser requests in Playwright and logs each one. A live ticker on the page keeps streaming data from an unapproved host, but the log has no entry for the connection.

Their filter is a request hook, registered with Playwright's `context.route` in a driver for the browser toolset. The toolset is a beta class in the Anthropic Python and TypeScript SDKs, and the driver is the code that operates the browser for Claude. A hook like this one has three blind spots: WebSocket handshakes, service-worker requests, and redirect hops. A ticker that streams over a WebSocket therefore connects unchecked.

Two changes address the gaps. The driver should block service workers. It should also check WebSocket handshakes and redirect hops with a hook that does see them. An egress policy enforced by the container's network covers requests that interception still misses.